**Listing and launching a use-case exercise**

To find out which use-case exercises the Agent SDK Workshop (`anthropics/agent-sdk-workshop`, for the Python Claude Agent SDK) offers, and then to start one, a participant uses the same subcommand twice. These exercises are called breakouts. Entering `./workshop breakout` alone produces the list, and appending a breakout's name, following the pattern `./workshop breakout <name>`, runs it:

```bash
./workshop breakout
./workshop breakout sre-agent
```

Windows users write `python workshop breakout sre-agent`.